Having words for what a piece of creative work is for is the first analytical capability that creators gain in "AI Fluency for Creative Work," a Claude Academy course on deciding whether and how to use AI in a creative practice. That vocabulary arrives in lesson two, once the opening lesson has set the stance of beginning without AI. The tool that provides it is named the Creative Value Lens.